**`CLAUDE_CODE_ARTIFACT_AUTO_OPEN`**

`CLAUDE_CODE_ARTIFACT_AUTO_OPEN` is an environment variable that affects what Claude Code does after publishing an artifact, the live web page it creates on claude.ai from a session. Normally, after an artifact's first publish, Claude prints the URL and your browser opens to the new page. Setting the variable to `0` in your environment keeps the browser from opening:

```text
CLAUDE_CODE_ARTIFACT_AUTO_OPEN=0
```